**What is Moni, the assistant I've seen mentioned alongside Lotte Homeshopping?**

Moni is the AI assistant of Lotte Homeshopping, a large Korean ecommerce company, and it is powered by Claude, Anthropic's AI model. Anthropic's case study describes Lotte Homeshopping as one of Korea's top home shopping operators, specializing in quickly sourcing trendy merchandise and delivering it to customers. Moni's job is to streamline the company's quality assurance (QA) processes and to give product partners 24/7 support. According to Anthropic's case study, the assistant reduces response times and improves satisfaction across Lotte Homeshopping's retail network.